The knowledge-synthesis skill in Anthropic's enterprise-search plugin matches the wording of an answer to Claude's confidence. High confidence, when multiple fresh, authoritative sources agree, calls for a direct statement such as "The team decided to use REST for the API redesign." Moderate confidence, when there is a single source or the material is somewhat dated, calls for naming the basis of the answer and noting that things may have evolved.